A version ID, which starts with `elst_`, identifies one version of Anthropic's eligibility list for zero data retention (ZDR) on Claude Platform. Anthropic can add companies to the list and remove them, and every change becomes a new version. To detect one, repeat the first request of the API list download and compare the ID with the one you hold. A changed ID means you download the new file and use it for end customers (your own customers) that you haven't marked as eligible yet.